**Glean Agents: do we have to build every one ourselves?**

You don't. The Claude Marketplace listing for Glean, a context platform for enterprise AI, says organizations can "build or use" Glean Agents, so creating your own and using existing ones are both options. Either way, the listing describes the agents as pairing Claude's reasoning with company context, meaning the knowledge, people, decisions and workflows that Glean connects across an organization's systems. With that pairing, Glean Agents complete multi-step tasks and take action across connected apps. That ability to act separates them from Glean Assistant, which the listing presents as a way for employees to find answers and make decisions.